Kofi maintains a research data pipeline and spends long stretches in Claude Code. Three things bother him: leftover scratch files when he closes up, key details he wants kept when the conversation's context gets condensed, and alerts from Claude that he would like to act on automatically.

The hook-development skill in Anthropic's plugin-dev toolkit describes a hook event for each. Hooks are scripts that run in response to Claude Code events.

- **SessionEnd** runs when the session ends. It is meant for cleanup, logging, and state preservation, which covers Kofi's scratch files.
- **PreCompact** runs before context compaction. It is used to add critical information that should be preserved.
- **Notification** runs when Claude sends notifications. It is used to react to user notifications.

If Kofi packages these in a plugin, he defines all three in `hooks/hooks.json`, each under its event name.